**Asking for a plan before any changes**

Zanele is about to restructure the booking system of a small theater. She wants Claude Code to think the work through first, and she usually types a long preamble asking it to outline steps. She also remembers an approval prompt that once stood between her and the planning stage.

Plan mode is the Claude Code mode meant for planning, and version 2.1.0 (January 7, 2026) made it quicker to reach in two ways. It added the `/plan` command shortcut to enable plan mode directly from the prompt. It also removed the permission prompt when entering plan mode, so users could enter it without approval.

Zanele types this at the prompt and then describes the restructuring:

```text
/plan
```

On 2.1.0 or later, no approval step is needed to enter the mode.